**Old conversation files piling up on shared servers**

Amara looks after several development servers and finds years of Claude Code conversation files on them, even though the desktop app clears idle sessions. She is about to write a nightly delete script.

Claude Code has settings for this. Claude Desktop on third-party (3P) leaves Claude Code's own transcripts of SSH and WSL sessions in place, and by default Claude Code keeps them at any age. To give them an age limit, Amara sets `cleanupPeriodDays` in Claude Code managed settings, or `desktopSessionCleanupPeriodDays` in Claude Code's user or managed settings. The setting goes on each SSH host and in each WSL distribution.

Managed settings call for care: new managed settings can replace Claude Desktop's policy, including the sandbox. She should follow Anthropic's documented procedure for adding a key to Claude Code managed settings.